A CI/CD pipeline that sets up Claude Platform on AWS workspaces needs to create, read, list, update and archive them, but it does not need inference permissions for that job. An IAM Allow statement limited to the workspace actions gives its role that access:

```json
{
  "Version": "2012-10-17",
  "Statement": [
    {
      "Effect": "Allow",
      "Action": [
        "aws-external-anthropic:CreateWorkspace",
        "aws-external-anthropic:GetWorkspace",
        "aws-external-anthropic:ListWorkspaces",
        "aws-external-anthropic:UpdateWorkspace",
        "aws-external-anthropic:ArchiveWorkspace"
      ],
      "Resource": "*"
    }
  ]
}
```

Actions such as `CreateInference` and `CreateBatchInference` are absent from it. This example is known as the provisioning automation policy.